# Deciding How to Switch Claude Code Managed Settings to `rbac_groups` Mode

Claude Enterprise organizations in the Claude Code Managed Settings API beta set the mode with `POST /v1/organizations/claude_code/managed_settings/configuration`, passing `mode` as `{"type": "organization"}` or `{"type": "rbac_groups"}`. Before choosing `rbac_groups`, the mode built on RBAC Groups (role-based access control groups), answer four questions.

**What will members outside the listed groups receive?** After the switch, a member who belongs to no listed RBAC Group gets the default settings. With no default set, that member gets no settings. The organization settings are not the fallback.

**Will the switch create a default for you?** It does so in one case: no RBAC Group settings and no default settings exist. The same write then copies the organization settings into a new default, and members keep what they had. That copy is taken once, so later edits to the organization settings do not reach it.

**Can the copy succeed?** When the organization settings cannot be copied, the request returns `400` and nothing changes. If the cause is that they cannot be read, are over 1 MiB or are not valid, set the default settings first and then switch, which avoids the copy.

**Does the switch depend on the group order you reviewed?** If it does, make it conditional. Send the current `rbac_group_order` and `rbac_group_order_version` along with the new `mode`, and the mode changes only if the order has not changed. A changed order produces a `409`, which calls for a fresh read and a retry.

All of these requests need the header `anthropic-beta: ce-claude-code-managed-settings-2026-10-06`.